**`not_attested` versus `attestation_not_enabled`**

Both of these `status` values describe manual controls, which only a person can check, in Claude's Compliance API security posture response (`GET /v1/compliance/organizations/{organization_id}/security_posture`). `not_attested` means that the control can be attested to but has no attestation in effect. `attestation_not_enabled` means that nobody in the organization can attest to the control. The difference lies in whether attesting is possible at all.